A physician has been asked to sign off on extracted values for a registry. One value looks right, but nothing shows where in the note it came from, so confirming it means reading the entire note again.

The clinical-note-extract skill, in the healthcare plugin of Anthropic's anthropics/healthcare repository, treats this as a failure in its own right: uncitable values, number 8 in its catalog. The entry describes a correct-looking value with no source span, meaning no verbatim passage from the note to back it. The reviewer cannot verify it without re-reading the whole note, which, in the catalog's words, "defeats the purpose."

Rule 5, cite every value, prevents it. Each field in a record carries its value and the verbatim span, and the validation pass includes a span check. The physician can compare the value with its quoted passage.